Snagajob is a plugin listed in the Claude marketplace at claude.com/marketplace/plugins/snagajob. Its tagline is "Find your next job." The plugin lets a person look for hourly jobs on Snagajob without leaving the chat with Claude. To set it up, the user clicks the "Add to Claude" button on the listing page.